**Example 200 response of Get Session Resource**

The example 200 response of Get Session Resource, a Managed Agents beta endpoint in the Claude API, shows a GitHub repository resource. It has seven top-level fields: `id`, `created_at`, `mount_path`, `type`, `updated_at`, `url` and `checkout`. The `type` value is `"github_repository"`.

```json
{
  "id": "sesrsc_011CZkZCKr6eXym1gWMPdQiu",
  "created_at": "2026-03-15T10:00:00Z",
  "mount_path": "/workspace/example-repo",
  "type": "github_repository",
  "updated_at": "2026-03-15T10:00:00Z",
  "url": "https://github.com/example-org/example-repo",
  "checkout": {
    "name": "main",
    "type": "branch"
  }
}
```